A legal secretary has just finished answering Claude's questions about a client document. He wants to know whether he must retype those answers somewhere else, and what kind of file he will get at the end.

With the Smarter Drafter MCP, which connects Claude to a firm's Smarter Drafter document automation engine, no retyping is needed. His answers flow directly into Smarter Drafter's assembly engine, the component that builds the document from the firm's approved template. The finished document is then returned in the same Claude conversation. It comes back in one of three formats: PDF, DOCX, or EML. The secretary collects the file from the conversation where he described the document and supplied its details.